A developer on a Linux machine, or on Windows with Claude Code running in WSL2, takes two steps to limit Claude's shell commands. The first is installing two packages on the system. The second is entering `/sandbox` inside Claude Code and selecting a sandbox mode. The order matters, because the packages come before the command. What these steps enable is Bash sandboxing, a feature that is off by default and restricts where commands can write files and which servers they connect to. It can be bypassed, so it shouldn't be treated as a security boundary.